The `<frontend_aesthetics>` snippet goes in the system prompt and pushes Claude Sonnet 5 away from the generic patterns that users label "AI slop." Its first sentence lists what to avoid in fonts, color schemes, layouts, and components, and its second lists what to use instead:

```text
<frontend_aesthetics>
NEVER use generic AI-generated aesthetics like overused font families (Inter, Roboto, Arial, system fonts), cliched color schemes (particularly purple gradients on white or dark backgrounds), predictable layouts and component patterns, and cookie-cutter design that lacks context-specific character. Use unique fonts, cohesive colors and themes, and animations for effects and micro-interactions.
</frontend_aesthetics>
```